**Swapping Claude Haiku 4.5 for Claude Haiku 5.5 next sprint. We refresh the first user message on each turn. Anything to test first?**

Test that refresh. Claude Haiku 5.5 runs the preserved-thinking prefix check, which confirms that the conversation before a replayed `thinking` block hasn't changed. Claude Haiku 4.5 doesn't run it, so edits that were harmless there can fail after the swap. The outcome depends on `prefix_mismatch_behavior`. On 2026-10-14, an edited history sent to Claude Haiku 5.5 produced these results:

| Setting | Result |
|---|---|
| `"error"` | 400 |
| `"drop_block"` | block dropped as `prefix_binding_mismatch` |
| unset | `thinking_mismatch_allowed` entry |

Rewriting the first message is an edit ahead of every later thinking block, which is exactly what the check looks for.